The statistical-analysis skill, part of Anthropic's Data Analyst plugin, chooses a measure of center according to the data. A symmetric distribution with no outliers gets the mean, described as the most efficient estimator. Skewed data gets the median, since it is robust to outliers. Categorical or ordinal data gets the mode, the only option for non-numeric values. When data is highly skewed and has outliers, with revenue per user as the example, the skill reports median and mean side by side, because the gap between them shows the skew.